**I heard Otter has a chat where a team can talk about one particular topic with the AI and with coworkers. Did I get that right?**

Yes, you did. Otter, the AI Meeting Assistant, offers AI-powered Chat, and the part of it you are describing is called Channel Chat. Anthropic's case study on Otter says Channel Chat lets teams hold targeted, topic-specific discussions, and the participants in those discussions include both colleagues and AI. The case study presents AI-powered Chat as the way Otter enhances collaboration, and it credits Channel Chat with keeping communication focused.